"Setting Up RTMS for AI" is a task in the Zoom plugin's AI Integration guide, in Anthropic's knowledge-work-plugins repository, and it has two steps. RTMS is the route to real-time meeting media. Step one configures an RTMS app in the Marketplace with the audio, video and transcript streams enabled. Step two handles a webhook, which supplies the connection details. The example code marks the steps with these comments:

```javascript
// 1. Configure RTMS app in Marketplace
// Enable: Audio stream, Video stream, Transcript stream

// 2. Handle webhook to get connection details
```